You save a change to the script that draws the custom bar in Claude Code, and the bar still shows its old output. The edit becomes visible once something causes the script to run again, such as `/compact` finishing, Vim mode toggling, or a `refreshInterval` timer elapsing if one is set. These causes are the status line's update triggers. Changing the `command` in the `statusLine` settings differs, because Claude Code runs a new command right away.